**Accepted values of `open_telemetry:` in `Anthropic::Client.new`**

`open_telemetry:` takes two kinds of value in the Anthropic Ruby SDK's client constructor. A hash supplies OpenTelemetry settings, with keys such as `tracer_provider:` and `traces:`. The value `false` creates a client that has OpenTelemetry tracing switched off.

```ruby
client = Anthropic::Client.new(open_telemetry: {tracer_provider: OpenTelemetry.tracer_provider, traces: {content_mode: :content}})
quiet_client = Anthropic::Client.new(open_telemetry: false)
```

Both lines build Claude API clients, and they differ only in what is passed to this one option.